**Doubling a test set from 25 to 50 cases**

Going from 25 held-out cases to 50, with each prompt run twice, does not halve the uncertainty in a Claude app's pass/fail score. It moves the margin from about 14 points either way to about 10. These margins are 95% confidence interval half-widths, estimated as `1/sqrt(n·reps)` with `n` test cases and `reps` runs per prompt. Anyone choosing a train/test split for hill-climbing, the loop of changing the app and re-running a fixed eval, should see this number for their own set before deciding.